Prospector, the Common Room data that the contact-research skill of the Common Room plugin searches for people not in the user's workspace, carries no activity, no scores and no Spark, Common Room's research on a contact's background and persona. For a person found only there, the skill tells Claude to skip Steps 2–5, which cover contact properties, Spark, account context and conversation angles. Claude produces the skill's "Not in Common Room" output instead.